**Short version, please: how do I open a prompt to Claude?**

Open with a clear, direct statement that uses an action verb and explicitly defines the task. Verbs such as "Write," "Create," or "Generate" work well at the front, followed by exactly what you want Claude to produce.

Two openings that follow this pattern are "Write three paragraphs about how solar panels work" and "Identify three countries that use geothermal energy." Each is an instruction in simple language, with the task stated up front. Starting a prompt this way sets Claude up for success and gives much better results right from the start.